A recipe app's sync job asks the Claude Files API about 60 stored dish photos, gets 57 back, and logs success because no error was raised. This is how the list endpoint treats `ids[]`, the query parameter for checking up to 100 known file IDs in one request. When an ID doesn't resolve to a file in your workspace, the API leaves it out of the response's `data` and returns no error.

Error handling alone therefore won't reveal the three absent photos. The developer has to compare the returned IDs against the requested IDs. With both collected as lists of strings, plain Python does it:

```python
missing = set(requested_ids) - set(returned_ids)
```

Here `requested_ids` holds the values sent as `ids[]`, and `returned_ids` holds the IDs of the files in `data`. Whatever remains in `missing` didn't resolve in that workspace.